**What `user.interrupt` stops and what it leaves**

`user.interrupt`, an event in Claude Managed Agents (beta), ends the model response immediately, although a tool call already running can complete first. The session then becomes `idle`, unless a workflow run holds it in `running`, and your next message resumes it. Actions the agent has taken and data it has sent are not undone. Workflow runs are not ended either. To close open runs, also send a `user.message` that asks the agent to stop them.